Claude Models on Google Cloud comes in two forms, Anthropic managed and Google managed. For the browser and computer use SDK toolsets, the beta Python and TypeScript classes that let Claude operate webpages and desktops, the two forms support identical models. Each lists, through the Messages API, the 14 models that the Claude API lists: Claude Fable 5.2, 5.1 and 5, Claude Mythos 5.2, 5.1 and 5, Claude Opus 5.6, 5.5, 5 and 4.8, Claude Sonnet 5.6, 5.5 and 5, and Claude Haiku 5.5.